A game developer clones a new repository and wants to make a session in it reachable remotely before he leaves his desk. On an earlier version, the command exited in any folder he hadn't opened before. His habit was to start a normal session first, approve the folder, quit, and then try again.

Claude Code 2.1.284 (September 28, 2026) made that detour unnecessary. It improved `claude remote-control`, the command that starts a Remote Control session, so that in a folder not yet trusted it asks for workspace trust on the terminal instead of exiting.

```bash
claude remote-control
```

He runs the command in the fresh clone and answers the trust question. The prompt appears on the terminal, so he needs to respond there before walking away.